**Q: My code leaves every old `cache_control` marker in the message history because I'm worried that removing one makes Claude's prompt cache forget that turn. Is that right?**

No, the old markers can go. In the multi-turn pattern for the Claude Messages API, each request marks the final block of its final message with `"cache_control": {"type": "ephemeral"}`, and blocks that carried a marker on an earlier turn are sent unmarked. Those blocks remain cached. A request that arrives within 5 minutes reads them from the cache even though they no longer have `cache_control`, and that read refreshes their lifetime. Within `messages`, then, only the newest final block needs the marker. The pattern also keeps a marker on the system message, so the system message is written back to the cache if it gets evicted.